Automatic prefix checking is the part of Claude prompt caching that searches for reusable cache entries on each request. Starting from a breakpoint, meaning a block marked with `cache_control`, it finds the longest prompt prefix that a prior request already wrote to the cache, within a lookback window of 20 blocks. Because of this search, one breakpoint placed at the end of the static content can be all that a prompt needs.